**Installation-setting writes and concurrency**

Installation-setting writes in the Claude Enterprise Plugins API control who can use an organization-owned plugin, for the whole organization or for one group. Send them one at a time for any given plugin. If several writes for that plugin arrive simultaneously, some may be answered with `503` and `x-should-retry: true`. Those requests can safely be sent again after a second or two. This guidance is separate from the API's per-minute rate limits.